The Reviewer is the part of Claude Science (beta) in Claude that checks Claude's work. By default it runs on demand, which helps users manage their usage. Users who want it can turn on auto-review. On Team and Enterprise, an admin may need to turn on some Claude Science features, and some aren't available to every organization.